**Q: I want to log how many tokens each Claude call uses and see why a reply ended. Does the Anthropic API give me that, or only the text?**

You get both along with the text. When generation completes, the Anthropic API returns a structured response containing three things:

- **Message:** the generated text.
- **Usage:** the count of input tokens and output tokens, where tokens are the small chunks of text that Claude reads and generates.
- **Stop reason:** why generation ended.

The response arrives at your server, so that is where you can read the usage counts and the stop reason. Your server then forwards the generated text to the client application, where it appears in the user interface.